An unexpected owner on a moved Claude Security project can mean that the original owner had left the organization before the move from the earlier version. In that case the project passed to a person it was shared with, or to an organization owner; otherwise owner and sharing normally stayed the same. In this Enterprise-plan beta, the project's owner or anyone with "Manage all projects" can fix it: under "Share," the role menu beside the intended owner's name has the option "Transfer ownership."